Sofia times her news summarizer by checking the clock before and after each Claude API call. The result doesn't say whether readers wait long for the first word or for the rest.

The `timed_stream()` helper in the Claude Cookbook's latency optimization notebook, written with the Python SDK, separates those waits. It starts a clock just before sending a streamed request and records three moments: the first thinking text, the first answer text (time to first token, TTFT) and the end of the reply (time to last token, TTLT).

```python
message, marks = timed_stream(**request)
marks.get("thinking"), marks.get("text"), marks["done"]
```

The `"thinking"` and `"text"` marks are left out if no such text came. Output tokens per second (OTPS) is not timed directly. The notebook estimates it by fitting TTLT ≈ calls × TTFT + output tokens ÷ OTPS + additional latency to the recorded runs.